One difference between model versions shows up at the top of the effort range. On identical tasks in an agentic coding product, the older Claude Fable 5.1 didn't launch subagents to look over its own output, while the newer model did so at higher effort levels such as `xhigh` and `max`. Reviewer subagents appearing in session logs at those settings match what Anthropic observed from Claude Fable 5.2.